**The `project_tag_value` object**

`project_tag_value` is the object that the beta Admin API for Claude Enterprise project tags returns when you add a value to a tag key's list. It carries `project_tag_key_id`, `value`, `created_at` and `archived_at`. A timestamp in `archived_at` marks the value as archived. The add request can be repeated safely, because a value that is already listed is returned unchanged.

```json
{
  "type": "project_tag_value",
  "project_tag_key_id": "tkey_011CApj74oBi3YEPAowfXi4W",
  "value": "CC-4410",
  "created_at": "2026-12-01T17:15:42Z",
  "archived_at": null
}
```